**Q: If I install a Claude Enterprise MCP tunnel with a setup token, who does the certificate work, and where does the CA key end up?**

The tunnel stack's setup component does the work. It creates the certificate authority (CA) and adds it, and it also issues and renews the server certificate that the stack's proxy uses. The CA key is in the deployment.

Of the three certificate options, the setup token leaves the most to the setup component, and it is the only one where the component creates the CA. One job still falls to you: replacing the CA in time for its expiry. If the key can't be in the deployment, use your own server certificate instead.